**Decision guide: adapting Launch Radar**

Launch Radar, Anthropic's Claude Managed Agent template for spotting launches that need legal review (repository anthropics/claude-for-legal), leaves several choices to the team that deploys it.

**Which tracker do you use?**
- *One of Jira, Linear or Asana:* set its MCP URL under `mcp_servers` in `agent.yaml` and `subagents/tracker-reader.yaml`, and drop the other two.
- *A different tracker:* swap in its MCP and update the system prompt of the ticket-reading worker, `tracker-reader`.

**Where should the memo go?**
- *A file is enough:* keep the default, `./out/`. There `memo-writer`, the only worker with Write access (tools `Read`, `Write`, `Edit`, no connectors), produces `./out/launch-radar-<date>.md`.
- *Slack, posted by the agent:* add a Slack MCP to the cookbook and update `memo-writer` to post after writing.
- *Slack, posted from outside:* have the orchestration layer pick up the file and forward it. This pattern keeps delivery out of the agent, which makes testing easier.

**Do the default trigger keywords match your product?**
The list in the `launch-watcher` system prompt is opinionated, with entries such as COPPA, HIPAA and AI vendor names. Where it doesn't match, the README advises removing inapplicable categories, adding domain terms (it names FedRAMP, PCI, HITRUST, TCPA and biometrics), retuning severity thresholds against the calibration table and re-deploying. This should happen before the first run, or the memo will miss the cases that it was built to catch.

**Is the privilege marking confirmed?**
`memo-writer` places the work-product header from the plugin config at the top of the memo. Variations apply by jurisdiction, so the exact marking should be confirmed with the general counsel before deployment.